**Auditing a feature list against the Bedrock beta**

An architecture drawn up from the Claude API guides may depend on capabilities that Claude Managed Agents doesn't have on Amazon Bedrock, where it is in beta. Strike webhook notifications, session outcomes and GitHub repository resources from the plan, along with fast mode, dynamic workflows, Dreams and credential vaults. Multiagent designs need a second look as well, because neither advisors nor `multiagent_20261001` can be used. For orchestrating several agents, the single type left to build on is `coordinator`.